**Q: While parsing a desktop extension allowlist event from the Compliance API, I ran into an `attestations` list. What goes in there, and why is it sometimes empty?**

The `desktop_extension_allowlisted` activity, which the Compliance API feed (`GET /v1/compliance/activities`) records when a desktop extension is added to an organization's allowlist, has an optional `attestations` array. It lists the legal attestations given with that change, and it is empty when the request carried none.

Every entry has two strings. The `type` names the attestation; "safe_for_phi", for example, means acceptance of the HIPAA notice shown for the change. The `content_hash` is a digest of the accepted legal text, as the actor's client reported it, without verification against a known document.

```json
"attestations": [
  {"type": "safe_for_phi", "content_hash": "..."}
]
```